Hidden from a plan and absent from state are two separate outcomes when you work with the beta Anthropic Terraform provider. Terraform saves configured values to state in plain text, and only write-only arguments, whose values are sent to the API without being stored, escape that. If a value has disappeared from plan output yet remains readable in state, that is the expected effect of marking it as sensitive.